Comment tagging in a neighborhood-forum moderation helper runs on `claude-haiku-4-5-20251001`, and the team is weighing Claude Fable and Mythos models for other jobs. Forum operators will pay for their own usage, so each model must work with Linked billing, the feature in beta on the Claude API through which customers link organizations to an app and Anthropic charges them for requests billed to them.

| Family | Supported models |
| --- | --- |
| Fable | `claude-fable-5-2`, `claude-fable-5-1`, `claude-fable-5` |
| Mythos | `claude-mythos-5-2`, `claude-mythos-5-1`, `claude-mythos-5`, `claude-mythos-preview` |
| Haiku | `claude-haiku-5-5`, `claude-haiku-4-5-20251001` |

The current tagging model appears in the Haiku row, so it can stay. Any request that sends `billing_policy` needs the beta header `user-profiles-billing-2026-10-01`.